**Design note: a long-running tool agent on Claude Opus 5.6 with thinking**

*Model behavior.* The agent sends Claude's thinking blocks (its returned reasoning) back to the Claude API with each request. Claude Opus 5.6 keeps thinking from all earlier turns by default. Candidate replacements with that same default are Claude Opus 5.5, 5, 4.8, 4.7, 4.6 and 4.5; Claude Sonnet 5.6, 5.5, 5 and 4.6; Claude Haiku 5.5; Claude Fable 5.2, 5.1 and 5; and Claude Mythos 5.2, 5.1, 5 and Claude Mythos Preview.

*Decision: leave the default in place.* Retained blocks make prompt cache hits possible across the conversation and don't hurt model performance. We accept the extra context window use. We also won't count on turning thinking off to save input, because earlier blocks can stay in the context and be billed as input with thinking off.

*Caching.* Each request that carries tool results caches the history, thinking blocks included. With interleaved thinking, blocks sit between tool calls, which means a strip or drop can invalidate a larger share of the cache. Our tasks involve long thinking that can outlast the 5-minute cache, so we use the 1-hour cache duration to keep hits.

*Overflow.* The API won't reject a request because input plus `max_tokens` exceeds the context window. It accepts the request, and generation that hits the limit ends with `stop_reason` set to `model_context_window_exceeded`. The agent therefore checks `stop_reason` on every response and uses token counting to measure the conversation before sending it.